An `anthropic.APIStatusError` from the Anthropic Python SDK has two attributes that a handler reads: `e.status_code` and `e.message`. Its `except` clause belongs after the more specific Claude API exceptions, such as `anthropic.RateLimitError`. Inside the handler, a status of 500 or higher counts as a server error to retry later. Every other status is reported as an API error using the message.

```python
try:
    response = client.messages.create(...)
except anthropic.RateLimitError:
    print("Rate limited")
except anthropic.APIStatusError as e:
    if e.status_code >= 500:
        print(f"Server error ({e.status_code}). Retry later.")
    else:
        print(f"API error: {e.message}")
```